**When the merge key has no effect**

Viktor inherited a fleet of workstations at an insurance company where Claude Code's managed settings come from a policy helper, configured with `policyHelper`. The company is adding Claude Desktop behind its Claude apps gateway, and a colleague at another firm told him to add `parentSettingsBehavior: "merge"` so that the app's policy would apply.

The advice is right for other fleets but doesn't carry over to Viktor's. That key is the opt-in for parent settings, the settings an app such as Claude Desktop passes when it starts Claude Code. On fleets where `policyHelper` supplies managed settings, Claude Code doesn't merge parent settings, so the opt-in can't be used there.

Viktor plans the rollout knowing that these workstations won't merge what Claude Desktop passes, such as the gateway's egress allowlist for a Code tab session under a `cli` policy.